**Questions and answers about the Zed and ClickHouse session on Claude Sonnet 5**

**Which webinar features Zed and ClickHouse running agents on Claude Sonnet 5?**
Its title is "Production-Grade Agents on Claude Sonnet 5: Live with Zed and ClickHouse." Anthropic offers it on demand as an inside look at real agentic workloads that the two companies run on the model, in production and at scale.

**Does it show the model in use, or only discuss it?**
It does both. Zed and ClickHouse each give a live demo, two in total, with Claude Sonnet 5 running in their own products on real workflows. The results that each company is getting are part of those demos.

**What do the two teams talk about?**
They explain how Claude Sonnet 5 serves them in sustained, high-volume agent work. Their accounts take in what the model unlocked, which design decisions mattered for keeping it dependable in production, and the places where it altered what they could ship. Both teams reflect on what didn't work as well as on what did.

**Who is the intended audience?**
Anthropic names people who are still deciding between models and people who are already building agents at scale.

**Who takes questions?**
The Q&A panel has three members who use Claude Sonnet 5 daily: a builder from Zed, a builder from ClickHouse and a member of the Anthropic team. Neel Chotai represents Zed, Ryadh Dahimene represents ClickHouse, and Musa Mohannad represents Anthropic.